**Which file goes where in a Claude Code plugin**

To add event handlers to a Claude Code plugin, a developer configures them in `hooks/hooks.json`; MCP server definitions go in `.mcp.json`. Helper scripts and utilities belong in `scripts/`. A slash command is an .md file placed in `commands/`, and a subagent definition is an .md file placed in `agents/`. A skill needs its own subdirectory of `skills/`, and that subdirectory must contain `SKILL.md`. The plugin also requires a manifest, stored as `plugin.json` in `.claude-plugin/`. Together these locations form the directory pattern that the `plugin-structure` skill of the plugin-dev plugin says every Claude Code plugin follows.